"Creating Your Loop Scenario", an exercise in Claude Academy's Teaching AI Fluency course, has three tasks for the instructor. First, discuss with the AI the need to shift from the Delegation-Diligence loop to the Description-Discernment loop. Second, work with the AI to create elements that help students explore how Product, Process, and Performance descriptions (what is created, how it is approached, how human and AI interact) evolve through Discernment and iteration. Third, plan how students will document the evolution of their shared context with AI.